# Questions and answers: finding an MCP App example to learn from

MCP Apps are interactive HTML interfaces that Model Context Protocol (MCP) servers return for display inside a conversation. Ready-to-run examples live in the `examples` directory of the modelcontextprotocol/ext-apps GitHub repository.

**My users want to review PDFs in the chat. Is that a job for an MCP App?**
Yes. Text descriptions fall short when someone wants to review a PDF, see a 3D model or preview generated images. An MCP App places the actual viewer in the conversation, where the user can pan, zoom and rotate. The media examples are `pdf-server`, `video-resource-server`, `sheet-music-server` and `say-server`.

**Which examples deal with speech?**
There are two, working in opposite directions. `say-server` is the text-to-speech example and is grouped under media. `transcript-server` is the speech-to-text example and is grouped under utilities.

**I want a live status dashboard. How does an MCP App help?**
It maintains a persistent connection and updates the display whenever metrics, logs or system status change, which spares the user from asking for the status again. Among the utilities, `system-monitor-server` is the one to look at; `qr-server` completes that group.

**Where can I see 3D graphics?**
`map-server` shows a CesiumJS globe, `threejs-server` shows Three.js scenes, and `shadertoy-server` shows shader effects.

**Is there anything for analysts or planners?**
For data exploration, the repository has `cohort-heatmap-server`, `customer-segmentation-server` and `wiki-explorer-server`. For business applications, it has `scenario-modeler-server` and `budget-allocator-server`.